# Self-Check: Effort, Speed and Cost on Claude Opus 5.6

Mark each statement true or false, then read the explanation.

**1. Thinking, effort and tool choice settings must be rewritten for `claude-opus-5-6`.**
False. Claude Opus 5.6, built for long-running agentic coding and knowledge work, takes the same settings in those three areas as Claude Opus 5.5.

**2. An effort level tuned on Claude Opus 5.5 gives the same amount of thinking on Claude Opus 5.6.**
False. The two models share five effort levels and the `medium` default, but a level doesn't map to identical thinking on each. The recommended approach is to start from `medium` and compare several levels on your own tasks.

**3. A Claude Opus 5.6 request with `speed: "fast"` can fail.**
True. The setting requests fast mode, and the API returns an error when fast mode isn't available for that request. Verify availability ahead of the switch from Claude Opus 5.5 and revise the requests that ask for it.

**4. An agent with search or document tools may cost more to run after the upgrade.**
True. Claude Opus 5.6 might read more than Claude Opus 5.5, sometimes beyond what the task calls for. If that reading raises costs, prompt the model to keep its research focused.

**5. Claude Opus 5.6 writes at greater length than Claude Opus 5.5.**
False. It writes more concisely, and in rare cases too tersely for detailed work such as legal review, where a request for full detail helps.

**6. Style prompts belong in new conversations.**
True. Prompts for focused research, full detail or progress updates (useful because Claude Opus 5.6 might call tools before stating a coding plan) avoid editing earlier turns when applied there.